Priya trades her own savings in the evenings and has written a Python strategy that looks very good on past prices. She suspects the result may be too good. Her code might be peeking at future data, or it might be fitted so closely to history that it means little. She already works in Claude Code and wants it to help her test the strategy properly.

The Thuztra plugin in the Claude marketplace is aimed at this. According to its listing, it teaches Claude Code to use the Thuztra desktop app for four tasks: checking the data, scanning for look-ahead (the peeking she worries about), backtesting Python strategies through Thuztra, and reading the app's curve-fit verdict honestly. The backtest itself goes through Thuztra, so Priya needs the desktop app as well as the plugin.